**Q: In what order do I set things up to get from nothing to a working Claude Managed Agents run?**

Claude Managed Agents (beta) rests on four concepts: agent, environment, session and events. The workflow touches them in five steps:

1. **Create an agent**, which defines the model, system prompt, tools, MCP servers and skills.
2. **Create an environment**, which says where sessions run: a cloud sandbox or a self-hosted one.
3. **Start a session** that references the agent and the environment configuration.
4. **Send events and stream responses.** Your user messages go in as events, and results come back over server-sent events (SSE).
5. **Steer or interrupt** when needed, by sending more user events or interrupting to change direction.

The first two steps produce configuration, while the session is the running instance that performs the task.